**We want to attribute spend to individual agents in a multiagent session. Can per-thread costs stand in for the number that the budget checks?**

Use them for attribution, but not for tracking the cap. In Claude Managed Agents (beta), a thread retrieval response includes `list_cost` and `active_seconds` in that thread's own `usage` object, priced for that thread. Those figures leave out the session's running-time cost, and each one is rounded independently. Their sum therefore won't exactly match the session's `list_cost`, the session's total at public list rates.

The budget is enforced against the session-level list cost. A multiagent session has a single budget shared by all of its threads, with no per-thread caps, so compare the session's `usage.list_cost` with `max_list_cost`.